After a refactor of the `anthropic` Ruby gem, a developer sees a beta feature flag vanish from outgoing requests and proposes joining all duplicate headers so nothing gets lost. CLAUDE.md in `anthropics/anthropic-sdk-ruby` explains why that goes too far. `Util.normalized_headers` is last-wins by design, since signed headers, a multipart `content-type` and a caller's `authorization` all rely on replacing an earlier value. The `anthropic-beta` header is the one comma-joined exception.

Beta flags reach that header from three places: the `betas:` param, generator-injected per-endpoint defaults and OAuth. All of them have to survive, so his fix must preserve flags from every origin while other headers keep replacing. When hand-written code names a flag, the generated `AnthropicBeta::*` constants age better than date literals.